An architect of internal software wants an agent to carry out a review with several layers: judge a document, which requires analyzing it, which requires pulling specific data out of it. He fears ending up with one huge component that does everything.

Agent Skills, the modular packages of knowledge, workflows and tool integrations that agents use when needed, avoid this because they are composable. Anthropic's guide "Building effective AI agents" explains that Skills can work together on complex tasks and can invoke other skills as needed. Its example is a chain of three: a compliance skill might call a document analysis skill, and that skill in turn uses a specialized extraction skill. The architect can follow the same shape, writing one skill per layer and letting the higher ones call the lower ones. The result is a hierarchy of capability without a monolithic implementation.